Requests to the Claude API that act as you personally, within one workspace of your choosing, come from an access token kept on the computer where you work. Getting the token takes an installation and a login. Once the `ant` command-line tool is installed, this command launches a browser for the login:

```bash
ant auth login
```

The token saved at the end covers only the selected workspace. Claude Platform calls this method CLI sign-in.